An operations engineer at a logistics company has a support agent that is deep into a long session. He wants to give it a whole set of tools through the Claude API's MCP connector at that point, and he wonders whether one header is enough.

He needs two. Under a beta that Anthropic announced on September 22, 2026, a `tool_addition` block in a mid-conversation system message can carry a tool's full definition, and that definition can be an MCP toolset when both of these headers are sent:

```
inline-tools-2026-09-15
mcp-client-2026-09-15
```

The first header is for carrying tool definitions in mid-conversation system messages. The second belongs to the MCP connector and is sent in addition to the first. The reason to add tools this way is that a tool added partway through a conversation does not invalidate the prompt cache.